Decide how far an uploaded plugin (a package of skills) should reach in Claude Tag, and that choice determines where an admin adds it. If it should go wherever a particular bundle applies, the bundle's own page is the place: select **Add** and then **Plugin**. If the whole of Slack should have it, look under **Claude's access** for the tab named **Skills and plugins**. An uploaded plugin stays unattached in the organization's catalog until one of these is done.